Automatic pause is an option of risk detection, the self-hosted Claude Managed Agents feature that reviews agents for risks. To enable it, go to the **Risk detection** page, click **More actions**, turn on **Auto-pause**, and confirm. Consider the effects first. A pause stops every running session of the agent, blocks new sessions, and ends the sandboxes of all its sessions. Resuming the agent doesn't bring those sandboxes back.